Which API can adjust Claude's token spending on any cloud platform? Neither Microsoft Foundry hosting (on Anthropic or on Azure) lists effort for Managed Agents, and neither do Amazon Bedrock (bedrock-runtime) and Claude Models on Google Cloud (Google managed). Among the clouds, Managed Agents effort appears for Amazon Bedrock, Claude Platform on AWS and Claude Models on Google Cloud (Anthropic managed). The API listed with effort everywhere, though with models that vary by platform, is the Messages API.